**Caching cut my wait on a single Claude API request. Can I just leave it on for the model comparison and skip evaluating it?**

Leave it on, but still evaluate it. In an eval-based latency search, caching is settled before you sweep model, effort and thinking. The test is to take one representative request shape and time it cold against cached, repeated rather than once. If you keep caching, it becomes part of the baseline, the reference setup that candidates are compared with.

A timing test shows seconds only, so caching still has to meet the eval. Where this search is what turned caching on, include one baseline without caching in the first pass over the eval tasks, next to the cached one.